**Q: Apart from AI reviewers commenting on pull requests, what else does Anthropic run in its CI stage?**

Deputy CISO Jason Clinton names two more layers in his July 21, 2026 article "How Anthropic secures its AI-native software development lifecycle." One is a round of testing focused on invariants, meaning properties that must always hold. His example is "user A can never read user B's data." This round triggers additional manual reviews.

The other layer is SAST (static application security testing). Anthropic combines its agentic scans with SAST tools, and those tools post directly on pull requests. Continuous integration at Anthropic therefore mixes agentic reviews, deterministic tooling and human checks.